The Google Drive file picker in Claude lets a user choose specific Drive files, in addition to having Claude search the Drive on its own. It lists the user's Google Docs, Sheets, and Slides. A picked file goes to one of two places. It is either attached to the current conversation, or added to a project's knowledge, where every chat in that project can use it. Only private projects accept Drive files.